The `source` object in a Claude Code `extraKnownMarketplaces` entry tells Claude Code where a plugin marketplace comes from, and it takes one of six types:

* `github`: a GitHub repository, with `repo`
* `git`: a git repository, with `url`
* `url`: a direct URL to a `marketplace.json` file, with `url`
* `file`: a local path to a `marketplace.json` file, with `path`
* `directory`: a local filesystem path, with `path`
* `settings`: a marketplace declared inline in the settings file, with `name` and `plugins`